**Q: What counts as an "enforcement action" on a user profile? I'd also like to know how to handle a kind my code has never seen.**

In the beta User Profiles API on platform.claude.com, a `BetaUserProfileEnforcementAction` is a limit that Anthropic has placed on the entity a profile represents and has not yet resolved. The object is a union, discriminated by its `type`:

```
BetaUserProfileEnforcementAction = BetaUserProfileEnforcementActionRestriction or BetaUserProfileEnforcementActionBan
```

A `type` of `restriction` corresponds to `BetaUserProfileEnforcementActionRestriction`, and a `type` of `ban` corresponds to `BetaUserProfileEnforcementActionBan`. More types may be added. When your code meets a `type` that it does not recognize, it should read that action as a `restriction`.